**I'm building `claude://code/new` links for SSH hosts. Do I have to fill in the port and folder every time?**

No, `ssh_host` is the only required parameter. A Claude Desktop SSH link, which opens the new-session page for a remote host, accepts four parameters in total:

- `ssh_host`: the host, as `host` or `user@host` (required)
- `ssh_port`: a port number from 1 to 65535
- `ssh_folder`: a folder on the remote machine
- `q`: URL-encoded text for the prompt box

The shortest valid form is therefore `claude://code/new?ssh_host=build.example.com`, and you add the other three only when you need them. Whichever parameters you use, the people opening the link need Claude Desktop v2.110.0 or later.